An upgrade ticket at a travel-itinerary builder reads "swap Claude Opus 5.5 for Claude Opus 5.6 on Amazon Bedrock, five minutes." The tech lead asks whether anything beyond the model string is involved.

Data retention is. Claude Opus 5.6 is a Covered Model, and Covered Models require 30-day data retention unless the account qualifies to use them with zero data retention.

That gives two paths. If retention is acceptable, the account needs a mode that keeps prompts and responses, such as `aws_review`, and the swap to `global.anthropic.claude-opus-5-6` can go ahead. If the team needs zero data retention, it should ask its account team whether it qualifies and keep calling Claude Opus 5.5 (`global.anthropic.claude-opus-5-5`) in the meantime. The move waits until the AWS or Anthropic account team has confirmed the account.